# How to set your default model, language and speed in Claude Code

Open your user settings file, `~/.claude/settings.json`, and add these keys. All three are also valid in project, local and managed settings.

```json
{
  "model": "claude-sonnet-5",
  "language": "japanese",
  "fastMode": true
}
```

**Step 1: pick the starting model.** `model` takes a model alias or a full model ID, and every new session uses it, which saves a visit to the `/model` picker. Switching models partway through a session remains possible. Without the key you get your account's default model. One case defeats this choice: when an admin has set an organization default model to override user selection, that model is what you get, whatever your user, project or local file says.

**Step 2: choose the reply language.** `language` is a string that Claude Code hands to Claude unchanged, as an instruction to always respond in that language. Any language name Claude can read is acceptable, such as `"spanish"` or `"french"`. Check your spelling, because the value isn't validated and a typo triggers no error. The value also determines the language of auto-generated session titles and of voice dictation. Dictation supports a fixed list of languages, whereas responses have no such list. If you omit the key, titles follow the language you converse in.

**Step 3: decide on fast mode.** The Boolean `fastMode` is unset, and therefore off, by default. Set it to `true` if you do live debugging or rapid iteration and accept a higher per-token cost. It takes effect only in sessions where fast mode is available.